An office manager wants a small tool that lets a new assistant into an executive's Zoom Mail mailbox, removes the previous assistant, and shows who currently has access. Zoom Mail calls this delegate access. The contractor building the tool needs the granular OAuth scopes, the per-endpoint permission names, for four calls.

According to the granular scopes reference in the partner-built Zoom plugin (Anthropic's knowledge-work-plugins repository), they are:

```
email:write:setting_delegate       grant delegate access
email:delete:setting_delegate      revoke delegate access
email:read:setting_delegate        get one delegate
email:read:list_setting_delegates  list delegates
```

Every one of the four also has an `:admin` variant, such as `email:write:setting_delegate:admin`. Listing has its own scope with a plural name, separate from the one for getting a single delegate, so the screen showing everyone with access uses `email:read:list_setting_delegates`.